**Sessions read their agent's settings live, don't they? So a conversation already in progress gets workflows as soon as I change the type.**

That isn't how this change works. In Claude Managed Agents (beta), updating an agent from `coordinator` to `multiagent_20261001` leaves every existing session unchanged. A session that was created before the update doesn't receive the new `multiagent` block, so it won't gain workflow runs or self-defined subagents from it.

Only sessions created after the update use the new block. The order is simple: send the agent update first, then create a session with that agent and send it the work. If a user needs the new abilities for a task that began in an older session, that task has to continue in a newly created one.